**`tool_use_id` links a Cowork tool result to its approval**

`tool_use_id` is the unique identifier of a tool call in Cowork's OpenTelemetry events. It appears on the `tool_result` event, which Cowork logs when a tool completes execution. The tool decision event for the same call, which records the tool permission decision, has the same value. Looking up that matching event shows how the call was approved. Cowork monitoring is available for Team and Enterprise plans.